A commercial real estate analyst spends most of her day working in Claude and wants facts about buildings and locations to come into the same conversation, without switching to another window each time. The Claude marketplace has a listing that fits: Cotality's MCP server, presented under the line "Access Cotality’s property and location intelligence."

The server is a set of tools from Cotality, and the listing describes it as something to use from within Claude. The page carries an "Add to Claude" button, which opens in a new tab. For access itself, Cotality directs people to its support or sales team. Her route is therefore the Cotality listing in the Claude marketplace, together with a request to Cotality for access.